When a company that offers Enterprise Frontier Safeguards (EFS) to customers calls Claude for its own use, it leaves out the user profile ID that it would otherwise put in the `anthropic-user-profile-id` header. The routing changes as well. Own-use traffic on Claude Platform goes through the company's internal organization.